S/4HANA cloud and ECC on-prem both fit the sentence "We use SAP," yet they are different problems on different tiers of access. A vendor name alone therefore cannot guide a connection. Five details are needed: vendor, product, version, deployment model, and the person who administers the system within the customer's organization. Collecting them is Step 1 of `custom-connector`, the Claude for Manufacturing skill for reaching systems with no vendor MCP.